A travel booking company runs three workspaces in its Anthropic organization: one for the customer chat assistant, one for internal analytics and one for experiments. It encrypts Claude data with its own AWS KMS key, and an engineer notices that nothing in the key policy stops the experiments workspace from using that key.

This is the behavior of customer-managed encryption keys (CMEK) on Claude Platform with the key policy from setup: that policy lets every workspace in the organization use the key. To narrow it, the engineer adds an optional condition to the AWS KMS key policy that names the allowed workspaces. With the chat and analytics workspaces listed and the experiments workspace left out, the experiments workspace can't use the key. An organization that wants all its workspaces to share the key can leave the condition out.